At a mid-sized agency, Kwame oversees three apps that talk to Claude: a terminal tool, a writing helper and an onboarding bot. Each has its own copy of the same formatting instructions, and the copies have drifted apart.

Moving the instructions into an MCP (Model Context Protocol) server as a prompt removes the duplication. MCP prompts are reusable and parameterized, and they can be shared across different clients and use cases, which makes the server more versatile. Kwame's team defines the prompt once in the Python MCP server with the `@mcp.prompt` decorator. Each app, acting as an MCP client, can request it at any time and supply its own arguments, such as a `doc_id`. The server's prompt function receives them as keyword arguments and customizes the content for that request.